**Q: `bundle_id` in Claude Tag Get Bundle Target: integer or string? What does it look like?**

It's a string. In the beta Claude Tag endpoint Get Bundle Target on the Claude API, `bundle_id` is a path parameter that carries the Bundle's identifier, and that identifier begins with `capp_`. It fills the first placeholder in the route:

```
GET /v1/organizations/claude_tag/bundles/{bundle_id}/targets/{target_id}
```

The prefix is a quick way to confirm you haven't swapped the two path values. A `capp_` identifier names the Bundle, while a `btgt_` identifier names the Bundle Target (the Bundle's attachment to a Slack channel or workspace) and belongs in `target_id`.